Three patches await review for a library's book-recommendation kiosk, which calls the Claude API. One was timed and scored for answer quality, one was only timed, and one is an idea nobody ran. All three carry the same label, "speedup".

In a measured Claude API latency search, where many changes are weighed on an eval, a diff's tag follows from its status in the options table, the one-row-per-change record.

| Status | Has met the eval? | Tag |
|---|---|---|
| kept, dropped or can't tell | yes | measured |
| kept, dropped or can't tell | not yet | quality not checked |
| not tried | no | proposed |

The scored patch is "measured" even if it was dropped or its outcome was unclear. The timed-only patch stays "quality not checked" until it meets the eval, and the untested idea is "proposed".